**Can a fast model get input from a more capable one partway through?**

Yes. On the Claude API, a faster model, called the executor, can turn to a higher-intelligence model in the middle of generation. Your application writes no handler code for this consultation, because Anthropic's infrastructure runs it as a server tool. The more capable model is called the advisor, and the feature that makes the consultation possible is the advisor tool.